**Bypassing generated properties in C# SDK code that must not throw**

Streaming, middleware and fallback code are examples of code in the Anthropic SDK for C# that must not throw. Where a generated property would raise `AnthropicInvalidDataException` for an absent, malformed or unknown value, such code may get the field by string key, for instance through `RawData` or `TryGetProperty`, with no review finding. Keeping fields that this version does not model is what `JsonObject` reads and edits of wire events do in `src/Anthropic/Helpers/Fallbacks`, and those go unreported too. `REVIEW.md` in anthropics/anthropic-sdk-csharp grants both allowances.